**Code review: a Python helper for Keycloak identity links**

Context: a self-hosted Claude Managed Agents deployment signs workload authorization grants, and a realm in Keycloak, the open-source identity and access management server, acts as the authorization server that accepts them. This plain Python helper prints the values that an administrator types into a user's **Identity provider links** tab.

```python
def link_values(issuer_url, agent_id):
    return {
        "Username": agent_id,
        "User ID": issuer_url + "/issuers/default/agent/" + agent_id,
    }
```

**Comment 1: wrong scheme.** **User ID** must equal the grant's `sub`, which starts with the deployment's issuer URL after `https` is swapped for `wimse`.

**Comment 2: fixed tenant.** When the operator gives a tenant ID for the agent, that ID takes the position of `default`.

```python
def link_values(issuer_url, agent_id, tenant_id="default"):
    base = issuer_url.replace("https", "wimse", 1)
    return {
        "Username": agent_id,
        "User ID": f"{base}/issuers/{tenant_id}/agent/{agent_id}",
    }
```

**Comment 3: one call per identity.** The author suggested running the helper once for a shared user. Keycloak never examines `agent_id`, and a separate user for every agent and every subagent is the replacement. Each user belongs to no group and links to the deployment's provider.

**Comment 4: inputs and timing.** For agents and subagents that already exist, take IDs and scopes from the operator during setup. New ones get users after the operator has set up their server. Until then, saving an agent that names the MCP server can be refused by the deployment.

**Comment 5: limits of the helper.** It assists with one gap only. Keycloak also skips `typ` and `resource`, so every other compensating setup step still has to be done, and any default those steps don't change stays as Keycloak set it.